A multiplayer game server written in Rust asks Claude Opus 4.6 for lines of character dialogue through Amazon Bedrock. The AWS credentials check out, yet the requests come back with a 400 error.

One thing to inspect is the API version. The latest Anthropic SDK sends `2026-10-21` by default, and Claude models numbered 4.6 or lower don't support that version on Bedrock; requests that send it can return a 400. When the Anthropic Rust SDK calls such a model on the `bedrock-runtime` endpoint, for example `global.anthropic.claude-opus-4-6-v1`, the client builder requires a default `anthropic-version` header with the value `bedrock-2023-05-31`:

```rust
use anthropic::platforms::bedrock;

let client = bedrock::ClientBuilder::from_env()
    .region("us-west-2")
    .default_header("anthropic-version", "bedrock-2023-05-31")
    .build()?;
```

The `.default_header(...)` call goes on the builder before `.build()`. The game server then sends its dialogue requests with `client.messages().create(params).await?` on this client.